A freight company's security engineer, Tomasz, wrote a script that swaps in a fresh carrier key for Claude in Slack. It assumes the entry still looks as he left it months ago, though other admins work on the same setup.

The script needs a read step before the swap. In the Claude Tag API, which is in beta for organizations on a Claude Enterprise plan, that key is stored in a credential inside a bundle, and someone might have changed the credential's hosts or settings. He fetches it with a key that has the `read:claude_tag` scope:

```bash
curl \
  "https://api.anthropic.com/v1/organizations/claude_tag/bundles/$BUNDLE_ID/credentials/$CREDENTIAL_ID" \
  -H "x-api-key: $ANTHROPIC_API_KEY" \
  -H "anthropic-version: 2026-10-21" \
  -H "anthropic-beta: experimental-claude-tag-2026-10-21"
```

The response shows the credential without its secret. Once the hosts and settings match what he expects, the script sends the new secret with a `POST` to the same URL, which needs the `write:claude_tag` scope.